A new QA hire is asked to hook his team's testing platform up to Claude, and he expects to hunt through settings pages for a long secret string to paste somewhere. With TestChimp MCP from the Claude marketplace, that step does not exist. Its listing says that sign-in is handled with OAuth, an authorization flow in which the user grants access on a consent page. On that consent page he chooses which TestChimp project to connect. Because the project is picked there, he has no API keys to copy. His job comes down to adding TestChimp MCP, signing in through OAuth, and selecting the right project when the consent page asks.